**Three jobs of `AgentToolContext`**

`AgentToolContext` has three roles on a self-hosted worker for Claude Managed Agents (beta). It fixes the working directory in which tool calls execute, it defines the path policy for the file tools (`read`, `write`, `edit`, `glob`, `grep`), and it can download the session's skills. `EnvironmentWorker` manages one automatically, while users of the session tool runner set it up themselves. The path policy is a guardrail rather than a sandbox: it covers the file tools alone and places no limit on `bash`.